Two needs come up after Claude draws something useful in a chat: placing a picture beside the concept in your notes, or returning later to play with the sliders again. Hover over the inline visual to handle either. For the notes, choose Copy as image. For keeping the interactive version beyond the conversation, choose Save as Artifact.